The Server Card extension for the Model Context Protocol (MCP) was chartered by SEP-2127, an Extensions Track proposal created on 2026-01-21 that also names the extension's Working Group and maintainers. The extension defines metadata documents that describe MCP servers before a client connects. Its normative wire format is not written inline in the SEP. The schema, field definitions, discovery mechanics and full security analysis are maintained in the `modelcontextprotocol/experimental-ext-server-card` GitHub repository.